**We have two research preview MCP tunnels in claude.ai, both tagged Beta. Same leak response for each?**

Not necessarily. The **Beta** badge is one sign that you should start with the research preview procedure, but it doesn't pick the steps. Open each tunnel's page from **Organization settings > Tunnels** and go by the banner or token shown there. A banner that says "This is a beta tunnel" leads to steps that revoke the Tunnels API keys, remove the connectors, and archive the tunnel permanently. A page that says "Use connect tokens for this tunnel," or that shows a **Beta token**, has a different set of steps. Your two tunnels could land on different paths, so check them separately.